Checking Claude's work in 1 click is possible when each answer carries a link back to the analytics product, and that is what one Claude marketplace listing promises. The workflow it describes starts with a user asking how to reproduce a bug, why a metric moved or where checkout is leaking. Claude finds the relevant pages and elements, calculates the funnel or metric, and then opens the sessions that lie behind the drop. The connector in question is Fullstory, and the links lead to Fullstory.